**Four kinds of entity behind a user profile**

An end customer registered through the Claude API's User Profiles can be classed in four ways: `individual`, `business`, `non_profit` or `government`. The classification comes from the platform that serves the customer, and it describes the kind of entity the profile stands for according to that platform. The name of the type that defines these four values is `UserProfileExternalUserEntityType`.

```
"individual"
"business"
"non_profit"
"government"
```